"Current threats to agentic systems" is a chapter of Anthropic's guide "Zero Trust for AI Agents." It says agentic systems face a distinct threat landscape and that the current threats identified by OWASP include prompt injection, tool and resource hijacking, identity and access privilege abuses, memory and context poisoning, and supply chain risks. After walking through these threats, the chapter argues that chasing individual threats keeps defenders reactive and that Zero Trust principles provide a more durable foundation.